Twenty-four is the number of tools named on the Claude marketplace page for working with Todoist tasks. Eight of the names begin with `find-`, four begin with `add-` and two begin with `update-`, while the remaining ten include `search`, `fetch` and `complete-tasks`. Together they reach beyond tasks to projects, sections, comments, activity, collaborators, assignments and workspaces. All 24 belong to the Todoist plugin for Claude.